**Q: What's the Kubernetes command for the tunnel client diagnostic on a Claude Enterprise MCP tunnel, and is one pod enough?**

The diagnostic is `doctor`, which shows how the tunnel client connects to Anthropic. On a Helm install you run it on every pod, not on a sample. Wait for the rollout to end, then list the pods and confirm that no old pod remains:

```bash
kubectl -n mcp-tunnel get pods -l app.kubernetes.io/component=gateway
```

For each pod in that list, replace `<pod>` with its name:

```bash
kubectl -n mcp-tunnel exec <pod> -c tunnel-client -- \
  /tunnel-client doctor --config /etc/tunnel-client/config/tunnel-client-config.yaml
```

If your install has a name other than `mcp-tunnel`, use that name in both commands.